# Hosts that stay open when the Enterprise Admin Console delivers settings

Three sets of hosts have to remain unblocked after leaving Claude Enterprise if the Enterprise Admin Console delivers settings to Claude Desktop on a third-party provider (Claude Desktop on 3P): claude.ai, api.anthropic.com, and the hcaptcha.com hosts. A network admin who still wants the first two usable only with the company's own organizations gets that result from Tenant Restrictions.